`claude_gdrive_integration_deleted` appears in the Claude Compliance API activity feed (`GET /v1/compliance/activities`) and means that a Google Drive integration was disabled for the organization. The object has a required `integration_id` string for the integration concerned. Its `folder_id` field is optional and nullable, and it holds the identifier of the Google Drive folder that the integration was connected to, when known. This request filters the feed to that type:

```
GET /v1/compliance/activities?activity_types[]=claude_gdrive_integration_deleted
```